Quotation marks belong around every Agent Skill version you store in JSON or YAML, because the Claude API's Skill version ID is a string even when it resembles a number. A pinned custom Skill entry for the Messages API `container` looks like this:

```json
{"type": "custom", "skill_id": "skill_01AbCdEfGhIjKlMnOpQrStUv", "version": "skver_01AbCdEfGhIjKlMnOpQrStUv"}
```

To find the value for `version`, read it from the response you received when creating that version, or look it up afterward through the List Skill Versions API.